`PreviousMessageID` is the field of `anthropic.DiagnosticsParam` that takes the ID of the previous response when a Go program uses Claude API cache diagnostics for prompt caching. From the second turn onward, it is set with `anthropic.String(previous.ID)`, where `previous` is the response from the turn before. The Claude Go SDK request carries `Diagnostics` on every turn, and only the first uses the explicit null `param.Null[string]()` here.

```go
Diagnostics: anthropic.DiagnosticsParam{
    PreviousMessageID: anthropic.String(previous.ID),
},
```